`safeguards` holds the session details, such as rules, folder paths and a user name, that Claude Desktop on third-party (3P) sends through an LLM gateway alongside an `anthropic-beta` value. While `inferenceGatewayAutoModeServerChecks` is on, Auto and Claude tab Manual requests carry both. The reach widens once Anthropic ends its built-in check of risky actions: wherever Auto mode is allowed, other modes can then send them too, for browser actions.